**Handling a duplicate server id when importing into the MCP Inspector**

Overwrite, skip and rename are the three choices the MCP Inspector offers when an MCP server being imported has an id that is already in use. The conflict can arise because an import is a merge: incoming servers join the entries already present in the Inspector's writable server list. That list is called the catalog, and imports go into the active one.